**A code review catches a missing `limit`**

A ski-resort app writes slope reports with Claude in message batches. A pull request changes the call that lists those batches, adding an undocumented URL value and a tag for the team's own traffic tooling. The reviewer notices that the original `limit: 20` appears only in the first argument and asks whether it survives.

It wouldn't. The `query` request option of the Anthropic TypeScript SDK takes the place of whatever query parameters the method was going to send, so any that are still wanted have to be listed inside it. The tag belongs in a header, which has its own option, `headers`:

```typescript
const page = await client.messages.batches.list(
  { limit: 20 },
  {
    query: { limit: 20, baz: "value" },
    headers: { "X-My-Header": "slope-reports" }
  }
);
```

With `limit` repeated in `query`, both values are sent.